Parsing JSON and jumping across product screens are two steps a user can skip when asking Claude about journeys and campaigns in Adobe Journey Optimizer (AJO). Instead, AJO's retrieve APIs are turned into answers written in plain language. This claim comes from the Claude marketplace listing for the Adobe Journey Optimizer plugin, which describes its AJO MCP server as being in beta.